"Code execution and file creation" is the setting that an individual Claude user must have enabled before skills will work. It sits in Settings > Capabilities on Free, Pro, Max, and Ultra plans, and the updated Settings layout names it "Create and edit files." Skills give Claude specialized knowledge and workflows. With the setting on, the user goes to Customize > Skills to enable example skills or upload skills of their own.